**Minimal Python for hitting a tunneled server?** *Messages API, no agent.*

Go through the MCP connector, the Messages API feature for remote Model Context Protocol (MCP) servers, and send a required beta header: `mcp-client-2026-11-21`, `mcp-client-2026-09-15` or `mcp-client-2025-11-20`. With the Python SDK:

```python
client = anthropic.Anthropic()

response = client.beta.messages.create(
    model="claude-opus-5-6",
    max_tokens=1000,
    messages=[{"role": "user", "content": "Use the hello tool to greet the team."}],
    mcp_servers=[
        {
            "type": "url",
            "url": "https://echo.YOUR_TUNNEL_DOMAIN_HERE/mcp",
            "name": "echo",
        }
    ],
    tools=[{"type": "mcp_toolset", "mcp_server_name": "echo"}],
    betas=["mcp-client-2025-11-20"],
)
```

Only the `url` is tunnel-specific: its host is `<subdomain>.<your-tunnel-domain>`, and its path depends on your MCP server. Send the request in the workspace where the tunnel was created. MCP tunnels on Claude Platform are in research preview on all models.